**The per-session `modal.Volume`**

A `modal.Volume` is mounted at `/workspace` in every Sandbox that the Modal demo of the `anthropics/claude-quickstarts` repository starts. The demo runs each managed-agent session in its own Modal Sandbox, and the volume is likewise per session. Because `/workspace` sits on that volume, the agent's working tree and any downloaded skills survive when the sandbox for the same session restarts.